The go-live checklist at a concert ticketing assistant has a single box for each venue operator: "Anthropic said yes." An engineer ticks it as soon as the approval comes back and prepares to move on.

For Enterprise Frontier Safeguards (EFS) on Claude Platform, that checklist needs more boxes. When `GET /v1/user_profiles/{id}` returns the operator's user profile with `programs.efs.status` set to `active`, Anthropic has approved the customer. Onboarding continues only after two features are also `active`: `storage` and `human_review_exemption`.

The revised checklist therefore has three items: the status, the `storage` feature and the `human_review_exemption` feature. If either feature remains `inactive`, the engineer follows the fixes for a feature that stays inactive and holds off on the next onboarding step for that operator.